**Which class does an async Python driver need?**

An async Python application that lets Claude operate a browser or a desktop has a dedicated class for each environment in Anthropic's Python SDK, where these toolsets are in beta. For webpages, the class is `BetaAsyncAbstractBrowserToolset20260801`. For a desktop controlled through screenshots, mouse and keyboard, it is `BetaAsyncAbstractComputerToolset20260801`. The two names differ only in `Browser` and `Computer`, and both end in `20260801`.